A customer-facing agent that should carry each person's preferences from one session to the next can keep them in a Claude Managed Agents memory store. Suggested upgrades are to give every end user their own memory store and their own credentials vault, and to consolidate with Dreams. Anthropic's `CMA_remember_user_preferences` cookbook is the origin of this design, and the launch-your-agent skill's examples bank offers it to founders as the archetype "Assistant that remembers your users".